# Worked example: building out an Asana task through the REST API

Suppose an agent has an existing Asana task and must break it down, label it, fill in a field and leave a note. The calls below come from the asana-api skill's reference in Anthropic's claude-tag-plugins repository. A `gid` is Asana's string identifier, and each JSON body sits under `data`.

First the agent creates a subtask with `POST /tasks/{task_gid}/subtasks`, sending a `name`. The subtask inherits the parent's workspace.

Next it records dependencies. `POST /tasks/{task_gid}/addDependencies` takes `dependencies`, and `addDependents` takes `dependents`, both as task gids. A wrong link is undone with `removeDependencies` or `removeDependents`.

For the label, `POST /tags` creates a tag from `name` and `workspace`. `POST /tasks/{task_gid}/addTag` then applies it, with the tag's gid sent as `tag`, and `removeTag` on the same path takes it off. `GET /tags/{tag_gid}/tasks` shows which tasks carry the tag.

The custom field is an enum, so the agent reads `GET /custom_fields/{custom_field_gid}` to see its `enum_options`. It then calls `PUT /tasks/{gid}` with `data.custom_fields` in this shape:

```
{"{field_gid}": value}
```

Here `value` is the enum option's `gid`. A string or number is also a valid value, and `null` clears the field.

Last comes the note. Asana calls a task's comments and system activity stories. `POST /tasks/{task_gid}/stories` with `text` (plain) or `html_text` (rich) adds a comment and returns `201`; only comment stories can be created. The agent can edit its own comment with `PUT /stories/{story_gid}` or delete it with `DELETE /stories/{story_gid}`.